**Exercises: classifying use for Enterprise Frontier Safeguards**

Before a company accepts the terms for Enterprise Frontier Safeguards (EFS, in beta on Claude Platform), the Verification Portal can ask whether an organization is **Internal use** or **Customer use**. Choose an answer for each case.

1. Only staff developers use Claude, for help with code.
2. A free recipe website shows visitors summaries written by Claude. Visitors have no way to prompt the model.
3. One organization carries both the staff coding traffic and the recipe website.
4. An admin chose **Customer use** by mistake and wants to revert.

**Answers**

1. **Internal use**, because only the company's team uses Claude. The program requirement that the portal can ask you to confirm is separating traffic with workspaces within 2 weeks.
2. **Customer use**. People outside the business use the product, and neither the zero price nor the missing prompt box changes that. Traffic must be separated with user profiles before customers are served. The answer can take effect immediately, and switching to it ends internal-only access and can block some requests.
3. **Customer use**. The portal can then create or link a separate **Internal use** organization, and the staff traffic moves there. Created or linked, the two organizations end up joined by a link that can't be undone.
4. The admin can't switch back alone and must contact Anthropic support. The same goes for removing a record that an organization doesn't process protected health information (PHI). Support also handles some switches in the other direction, for example for organizations whose company accepted the terms, or that have Cyber Verification Program access or any form of zero data retention.